# How to scaffold, use and turn off a personal Claude Code plugin

These steps create a Claude Code plugin that is present each time you start a session. A plugin is a directory of components such as skills, and its manifest is the `plugin.json` file that names it.

**1. Scaffold it.** From your shell, run:

```bash
claude plugin init my-tool
```

Claude Code creates `~/.claude/skills/my-tool/`, puts `.claude-plugin/plugin.json` and a root `SKILL.md` inside, and prints:

```
✔ Created plugin "my-tool" at ~/.claude/skills/my-tool
It will auto-load next session as my-tool@skills-dir. Run /reload-plugins to load it now.
```

If you also want a skill generated under the plugin's `skills/` directory, add `--with skills` to the command.

**2. Load it.** Start a new session, or run `/reload-plugins` in one that is already open. Automatic loading doesn't happen if your administrator has blocked skills-directory plugins, the term for plugins that live in `~/.claude/skills/`.

**3. Call its skills by the right name.** The root `SKILL.md` doubles as a personal skill, so its command is `/my-tool`. Don't type `/my-tool:my-tool`. A skill that sits under `skills/` carries the plugin name as a prefix, as in `/my-tool:example`.

**4. Stop loading it when you're done.** You have two options: delete the `~/.claude/skills/my-tool/` directory, or disable the plugin from your shell with the ID printed in step 1.

```bash
claude plugin disable my-tool@skills-dir
```

The part after `@` normally holds a marketplace name. Here it reads `skills-dir`, since this plugin comes from your skills directory and no marketplace is involved.